Esc, pressed a single time in Claude Code, interrupts Claude partway through a response and lets you type again. It is useful when a reply is heading somewhere you did not intend and you would rather give a new instruction than wait for it to finish. A single press is different from a double press: Esc, Esc opens the rewind/checkpoint menu. Shortcuts vary slightly across terminals and IDEs, so check `?` inside the session for your exact list.